# How to have Claude Code watch a CI job while you keep working

The Monitor tool lets Claude observe something in the background and respond to changes without pausing your conversation. These steps use a CI job, and the same approach covers a PR's status, a log file, a directory, or a long-running script.

**1. Confirm that Monitor is available.** Windows users need Git Bash installed. If you run on Amazon Bedrock, Claude Platform on AWS, Google Cloud's Agent Platform, or Microsoft Foundry, or have set `DISABLE_TELEMETRY` or `CLAUDE_CODE_DISABLE_NONESSENTIAL_TRAFFIC`, you need v2.1.310 or later whenever feature-flag fetching is off.

**2. Ask in plain language.**

```text
Poll the CI job for this branch and tell me when its status changes.
```

**3. Expect your Bash rules to apply.** A command run by Monitor is checked against the same `allow` and `deny` patterns you set for Bash. In auto mode, where a classifier reviews actions, allow rules naming `Monitor` are set aside along with the other broad allow rules that mode drops, so the classifier examines Monitor commands just as it does Bash commands.

**4. Plan for the deadline.** A watch Claude starts lasts 5 minutes by default and 30 minutes at most. In a non-interactive run given a single prompt with `-p`, the ceiling is 10 minutes. When time runs out, the watch ends and Claude receives one notice, which lets it restart the watch if the job is still running.

**5. Stop it when you're done.** Tell Claude to cancel the monitor, or end the session. If a subagent started the monitor, stopping that subagent, for example from `/tasks`, stops the monitor too.